Reviewing an architecture plan, a team lead named Grace sees two OAuth sign-ins: one when the assistant connects to the team's MCP server, and another when a tool reaches a file storage service. She asks whether one of them is a duplicate.

They are two different things in the Model Context Protocol (MCP), as the 2026-07-28 specification defines them. MCP authorization is the required OAuth flow between the MCP client and the MCP server. External, or third-party, authorization is an optional authorization between the MCP server and a third-party resource server, here the storage service. It is initiated via URL mode elicitation, in which the server asks the client to send the user to an external URL.

Grace's plan is right to show both, since neither replaces the other. URL mode dates from version `2025-11-25`, and its design may change in future revisions.